The delete of a storage destination is the step that ends Anthropic's use of an Amazon S3 bucket in customer-owned storage for Enterprise Frontier Safeguards (EFS), which is in beta. It applies to a bucket whose status is **Draining**, meaning a workspace once used it and none does now. The delete is permanent, with no undo. Not every organization can perform it. Claude Platform on AWS blocks it once a workspace has used the destination, and Claude Platform allows it only when Anthropic's records show that the organization uses Claude for internal tools alone.